# Before you connect an MCP server: four questions for self-hosted Claude Managed Agents

Settle these points with the owner of an MCP server before agents on your self-hosted Claude Managed Agents deployment begin calling it.

**Whose identity arrives in a workload authorization grant?** The agent's. A grant names no user. It contains the agent's ID, a tenant ID, and a workspace ID, and in the documented grant setup the latter two are always `default`. If the `wag` vault credential has a scope or an authorization server tenant (`aud_tenant`), the grant includes those too.

**Does the MCP server ever echo an access token?** Ask whether a token can appear in an answer such as a tool result. The Managed Agents server doesn't always strip it out. A token that remains is added to the session history, and it then travels to the inference provider, to workers, into the database and its backups, and to anyone who can read that session.

**Are you counting on an environment to restrict a sensitive system?** Suppose that only one environment's workers can reach an internal network. That placement does not limit who uses it, because every caller with a role can run sessions in every environment, and the server API key reaches them all. One deployment means one tenant and one trust level.

**Are you counting on the caller's role to restrain the agent's code?** Roles bind only what a caller requests with their own token. Code that the agent executes can call the Managed Agents server using any credential found in its sandbox, whatever role the person who started the session has.